# How to remove a Slack channel from Claude Tag with Terraform

These steps apply to the `anthropic_beta_claude_tag_slack_channel` resource in Anthropic's Terraform provider. The Claude Tag API is in beta and limited to Claude Enterprise organizations. Removal is permanent: the channel's sessions and memory go with it.

**1. Find out whether Claude is on.** Read the channel's data source with `include_inherited = true`, which returns the settings that apply after inheritance, and look at `settings.enabled`. While Claude is on, the API ordinarily rejects the removal with `slack_channel_enabled`. A restricted compliance configuration is the exception: there, leave `enabled` unchanged.

**2. Apply the preparation separately.** Set `deletion_protection = false` on the resource, and if Claude is on, set `enabled = false` inside `settings`. Apply before going further. As long as `deletion_protection` is `true`, the plan fails for all three actions that destroy a channel resource: running `terraform destroy`, deleting the resource block, and changing the `slack` argument.

This step can't be merged with the next one. The provider takes `deletion_protection` from Terraform state, not from your configuration, so the new value has to be applied before a removal can be planned.

**3. Destroy the resource.** Delete the block and apply, or run:

```bash
terraform destroy
```

**4. Handle a `400` with no code.** This response means the channel has a setting that prevents the API from removing it. Switching Claude off makes no difference. Stop managing the channel in Terraform, then ask an organization owner to remove it in claude.ai.